**Q: I'm a postdoc with a grant deadline coming. Am I right that Anthropic pitched Claude's web search for academic writing like proposals and lit reviews?**

Yes. Anthropic's March 20, 2025 announcement listed researchers among the popular users of Claude with web search and said they can build stronger grant proposals and literature reviews. It described three ways the feature helps: searching across primary sources on the web, spotting emerging trends, and identifying gaps in the current literature. Anthropic also said that information Claude takes from the web comes with direct citations for fact-checking. The feature launched with Claude 3.7 Sonnet.